**My hooks skill has the description "Provides guidance for working with hooks." It's short and accurate, so it should be fine, shouldn't it?**

It isn't. The skill-development skill in Anthropic's plugin-dev toolkit for Claude Code uses that exact line as its example of a weak trigger description. It calls the line bad because it is vague, has no specific trigger phrases (the words a user would say) and is not third person. The version it marks as good is:

```yaml
description: This skill should be used when the user asks to "create a hook", "add a PreToolUse hook", "validate tool use", or mentions hook events. Provides comprehensive hooks API guidance.
```

That rewrite is in third person, quotes specific phrases and names concrete scenarios.